**Hunting for a separate browsing URL**

An island-hopping app has Claude check ferry operators' sites for sailing changes. Its developer is annotating routes in a home-made outbound proxy and has left an empty row for a dedicated browsing address, expecting the data terms to attach there.

The row can go. With the browser use tool, the application runs the browser itself and declares the toolset inside an ordinary Messages API request:

```json
"tools": [{"type": "browser_toolset_20260801"}]
```

Only one endpoint is listed under the tool's data handling terms: `/v1/messages` with the `browser` toolset. The developer therefore annotates the existing `/v1/messages` route. For calls that carry the toolset, the note says that they are eligible for zero data retention (ZDR), with restrictions applying to Covered Models, and that they are not HIPAA eligible.